`invalid_grant` during a Zoom token refresh means that the refresh token has expired or been revoked, according to the Zoom plugin's authentication guide in Anthropic's knowledge-work-plugins repository. The user then has to re-authorize the app, so the code catches the error, inspects `error.response?.data?.error`, and redirects the user to the OAuth flow.

```javascript
try {
  const newToken = await refreshToken(refreshToken);
} catch (error) {
  if (error.response?.data?.error === 'invalid_grant') {
    // Refresh token expired or revoked
    // User needs to re-authorize
    redirectToOAuth();
  }
}
```